A CSV that the assistant produced with a tool in a Claude Enterprise chat is listed under `generated_files`, and this Compliance API request in curl retrieves it:

```bash
curl --fail-with-body -sS \
  "https://api.anthropic.com/v1/compliance/apps/chats/generated-files/claude_gen_file_01TbR8wAcCeFhJkLnPqStUvX/content" \
  -H "x-api-key: $ANTHROPIC_COMPLIANCE_ACCESS_KEY" \
  -H "anthropic-version: 2026-10-21" \
  --output "requirements_summary.csv"
```

Note the hyphen: the array is `generated_files`, but the path segment is `generated-files`. Had the ID come from the message's `files` array, the segment would be `files`. The `x-api-key` header holds a Compliance Access Key.